**Revoking a site's sandbox access without restarting**

Someone who has let sandboxed commands reach a site and wants to take that back can open `/permissions` in Claude Code and delete the site's rule. In foreground sessions, version 2.1.353 (December 18, 2026) made the deletion take effect at once instead of requiring a restart. The grant that the deletion ends is the sandbox site's "always allow".